After creating a release tag for her Claude Code plugin, Mei keeps forgetting the second step, so teammates can't see the tag on the shared repository. She would like one command that does both.

The `--push` flag of `claude plugin tag` pushes the tag after creating it. The destination is the remote named by `--remote <name>`, which defaults to `origin`. For a remote that Mei calls `upstream`:

```bash
claude plugin tag --push --remote upstream
```

With the default remote, a successful run prints a line such as `Created tag formatter--v1.0.0` and then `Pushed to origin`. When the command doesn't push, it prints the push command for her to run herself.

One failure case matters in scripts. If the push fails, the command exits with an error, but the tag has still been created in her local repository.